**MCP elicitation example: booking approval**

Elicitation in the Model Context Protocol (MCP, version `2026-07-28`) lets a server request information from the user during an interaction, and final booking approval is a typical use. A travel booking server sends a structured request that includes the trip summary, for example Barcelona flights June 15-22, a beachfront hotel, and a total of $3,000. The request also has fields for preferences such as seat selection, room type, or travel insurance. Later in the booking, the server can elicit traveler details for the flights, special requests for the hotel, or emergency contact information.